A veterinary clinic's developer is writing the handler for an app whose lead agent delegates appointment reminders and vaccine schedules to helper agents. She wants one connection that reports on every helper, and she needs to know which cases her switch statement must cover.

In Claude Managed Agents (beta, header `managed-agents-2026-04-01`), each agent in a multiagent session works in its own session thread. The session-level stream at `/v1/sessions/{session_id}/events/stream` is the primary thread, and it surfaces six thread event types:

- `session.thread_created`: a thread was created.
- `session.thread_status_running`: a thread started activity.
- `session.thread_status_idle`: the agent awaits input.
- `session.thread_status_terminated`: the thread accepts no further input.
- `agent.thread_message_received`: a subagent sent the primary agent a report or question.
- `agent.thread_message_sent`: the primary agent sent a subagent a task or follow-up.

This view is condensed, so a subagent's full activity isn't on it.